All tests pass on Ingrid's laptop, yet she worries that the company gateway in front of her electronics shop's assistant might alter requests in production. Unit tests cannot settle it. The commerce-prompt-caching skill in Anthropic's commerce-builder plugin recommends a check in the deployed environment: run one three-turn conversation and read the usage of the second and third turns. A proxy or retry layer that rewrites requests shows up in this check and nowhere else. In the `anthropics/commerce-agents` reference agents, each turn's usage arrives on the `turn_complete` event as `usage`, with the turn's calls summed. Ingrid holds a three-message chat through the real gateway and inspects turns two and three; by the skill's rule, zero cache reads on the second turn means the prefix changed.